**Q: What are the "Cores" in Amass?**

Cores are the datasets into which the Amass Connector, a life sciences connector in the Claude marketplace, organizes its data. There are six. BioMedCore holds peer-reviewed publications and conference abstracts, TrialCore holds clinical trials, and DrugCore holds drugs and molecules. RegulatoryCore covers FDA and EMA approvals, GeneCore covers human genes, and PatentCore covers life science patents. PatentCore is labeled Preview in the listing, and it is the only one of the six Cores that carries that label. Each Core has its own search tool and its own record-retrieval tool in the connector.